The **old fingerprint** matters when the certificate authority (CA) that setup created for a Claude Enterprise MCP tunnel install is replaced mid-correction. Replacement is called for if an Owner finds the install's fingerprint revoked under **Certificates** on the correct tunnel. Record the old fingerprint, then use it in cleanup step 2, the comparison with the wrong tunnel's installs, and in step 3, the revocation on the wrong tunnel's page.